Search text and user identity never enter the server logs when Claude looks something up on Claude Academy. What is logged is which tool ran, which filter values were used, which page was read, how many results came back or an error code, and the name and version the MCP client reports. The search words do reach the server, and one of Anthropic's service providers processes them too where ranking is by meaning. Beyond those words or a page path, the conversation stays unseen by the Claude Academy connector, which works without any account, sign-in, or token.